**MCP 2.0, its extensions, and what a Claude plugin can contain**

A plugin for Claude is assembled from smaller parts: MCP connectors, Agent Skills, or both. Because connectors and MCP servers figure so heavily in plugins, the version of the MCP spec that Claude supports matters to plugin developers. In its September 25, 2026 post "Build plugins for Claude," Anthropic stated that Claude supports the latest MCP spec. That spec is commonly referred to as MCP 2.0, and it includes a stateless core.

Alongside the spec, Anthropic named two MCP extensions that developers can use to improve the experience of using a plugin. The first, MCP Apps, puts interactive UI inside chat. The second, Enterprise Managed Auth, is aimed at enterprise users and gives them zero-touch OAuth. The two address separate concerns, since one governs what a user interacts with in the conversation and the other concerns authorization. Anthropic added on that date that support for more MCP features and extensions was coming soon.

MCP servers and skills are not the only possible contents of a plugin. In Claude Code, a plugin can also include LSPs, commands, hooks, and agents. Anthropic tied these four component types specifically to Claude Code. A developer planning a plugin therefore has two separate questions to settle: which components to package, and whether to adopt MCP Apps, Enterprise Managed Auth, or both.